"Look up the lot, then the auction history, then the shipping rate" is the routine of an antiques-bidding assistant. Its developer assumes that such a sequence is impossible unless Claude reasons between the steps, and plans to orchestrate each call by hand as a fallback.

That fallback isn't required. On the Claude API, Claude can chain tool calls with or without interleaved thinking, which means thinking blocks placed between tool calls. Interleaving changes only where those blocks appear.

Interleaved thinking covers both client tools, such as the assistant's own lot lookup, and server tools. With server tools, a single response can hold thinking blocks between its calls. The assistant's parser should therefore walk the entire response content rather than expect reasoning only at the top, and it should keep the blocks in their original order when sending the message back with tool results.